**I've only used `client.messages.stream()` for plain text. Now my Claude chat app needs tools too. Does one `for await` still cover it?**

You need two. With tools, the TypeScript SDK's beta tool runner works in iterations, and setting `stream: true` gives each iteration its own message stream. The outer loop hands you those streams one at a time, and the inner loop reads the events of the current one.

```typescript
const runner = client.beta.messages.toolRunner({
  model: "claude-opus-5-6",
  max_tokens: 64000,
  tools: [getWeather], // a tool made with betaZodTool
  messages: [
    { role: "user", content: "What's the weather in Paris and London?" },
  ],
  stream: true,
});

for await (const messageStream of runner) {    // one per iteration
  for await (const event of messageStream) {   // that iteration's events
    console.log(event.type);
  }
}
```

Note that the entry point is `client.beta.messages.toolRunner`, under the `beta` namespace of `@anthropic-ai/sdk`.